After a load test with many failures, an on-call engineer wants to know, call by call, whether her MCP server's tool rejected the request or never answered at all. The two problems go to different teammates.

The per-call NDJSON file that the MCP Inspector CLI writes with `--load --output <path>` separates them through the `outcome` field, which has three values:

* `ok`: the call succeeded.
* `tool_error`: the tool ran and reported a failure, and `message` holds the result's text.
* `error`: the call threw, and `message` holds the thrown message.

```json
{"seq":17,"worker":3,"startMs":412.5,"latencyMs":14.218,"outcome":"ok"}
{"seq":18,"worker":0,"startMs":415.02,"latencyMs":30001.4,"outcome":"error","message":"Request timed out"}
```

Filtering on `tool_error` gives her the failures that the tool itself reported, while filtering on `error` gives cases like the timeout in call 18. Warm-up calls are absent from the file.